A generic enforcement posture, a generic approval chain and a generic clearance threshold are what an IP team gets from a generic configuration, because each command in the ip-legal plugin reads what the setup interview wrote. Supplying the actual approval chain, the actual "when we send a C&D" (cease-and-desist) trigger and the actual brand watch list is said to separate "a legal AI tool" from "a tool that works the way you work." Claude offers this argument when a user objects to the time cost, as directed by the `cold-start-interview` skill in anthropics/claude-for-legal.